**Q: How do I pull a single field out of JSON or nested data across warehouses?**

Each dialect has its own notation, listed in the SQL dialect reference of the data-context-extractor skill in Anthropic's data plugin:

```
Snowflake (variant/JSON)     variant_col:field_name
Databricks (JSON)            json_col:field_name   or   GET_JSON_OBJECT()
MySQL (JSON)                 JSON_EXTRACT(col, '$.field')   or   col->>'$.field'
PostgreSQL/Redshift (text)   json_col->>'field_name'
PostgreSQL/Redshift (JSON)   json_col->'field_name'
BigQuery, Databricks struct  struct_col.field_name
```

Snowflake and Databricks both use colon notation for JSON-style data. In PostgreSQL/Redshift the operator determines what comes back: `->>` returns text and `->` returns JSON. Struct columns are a separate case, and both BigQuery and Databricks reach their fields with dot notation.